Suppose Claude Desktop on 3P connects through Microsoft Foundry, through a Claude apps gateway with `code` settings in its policy, or through a provider other than **Gateway** with a custom base URL that isn't at Amazon's or Google's own host. By default, sessions there inline all MCP tool schemas, because MCP tool search starts switched off. Claude Code's other experimental beta features are suppressed with it. The provider's Auto mode review and the per-turn control and thinking header values are exempt from that suppression.